**`requestDisplayMode` with an undefined value**

`requestDisplayMode` is the MCP Apps SDK call that a view's script uses to ask Claude for a different display mode. A view is one rendered instance of an MCP App's UI. The SDK sends a `ui/request-display-mode` request, and the call normally resolves with the mode that Claude set. Passing a value that the SDK doesn't define, such as `sidebar`, makes the call reject with an invalid params error, and no mode is returned. The defined values are `inline`, `fullscreen`, and `pip`.